**Handing a saved conversation to a partner company**

Your application finishes a research session on Claude and passes the full message history to a partner, who continues it under a separate, unlinked account. If Claude Sonnet 5.5 wrote the `thinking` blocks in that history, the partner's calls go through without an error, but the model answers without that reasoning: the blocks are removed first. Reasoning from Claude Sonnet 5.5 stays with the account that created it or a linked one. Had an earlier model written the blocks, this account rule would not touch them.